**Worked example: a monthly check-in with PocketSmith Complete Access**

Suppose someone who runs a household budget in PocketSmith, the personal finance software, has added the PocketSmith Complete Access connector to Claude. The connector works on live PocketSmith data, and requests are made in plain language. A monthly check-in could run in four steps.

**Step 1: review the budget.** The user asks how the budget performed and how spending trends compare across periods. Both are among the budgeting uses that PocketSmith lists for the connector, along with access to monthly reviews. The connector's tool list includes `get_budget` and `get_budget_summary`.

**Step 2: find what repeats.** Next comes a request for recurring expenses and for a financial health snapshot. The tool list has entries named for each of these, `find_recurring_expenses` and `financial_health_snapshot`.

**Step 3: look ahead.** The user then asks about future cashflow and net worth. The connector makes these predictions with PocketSmith's own forecasting engine, and its tools include `cash_flow_forecast` and `forecast_accuracy`. At this stage the user can also manage budget events, which PocketSmith describes as the events that map out your future.

**Step 4: move to PocketSmith itself.** To finish, the user describes the report they need to see in PocketSmith. The connector provides a deep link, meaning a link that leads to that exact report in PocketSmith.

Should the user need a particular record along the way, the listed tools also include `get_account`, `get_attachment` and `get_category`.